**Exercise: find five mistakes in a Claude Managed Agents configuration**

This agent definition is meant to connect Linear's MCP (Model Context Protocol) server and add a custom tool that the application runs. It is deliberately wrong.

```json
{
  "mcp_servers": [
    { "name": "linear", "url": "https://mcp.linear.app/mcp" }
  ],
  "tools": [
    { "type": "mcp_toolset", "mcp_server_name": "linear_mcp",
      "default_config": { "enabled": false },
      "configs": [{ "type": "mcp_toolset", "name": "<tool name>", "enabled": true }] },
    { "type": "custom", "name": "web_search",
      "description": "Fetch current weather for a city.",
      "input_schema": { "type": "object",
        "properties": { "city": { "type": "string" } },
        "required": ["city"],
        "permission_policy": { "type": "auto" } } }
  ]
}
```

**Answers**

1. The server lacks `"type": "url"`. It is required, along with a unique `name` and a `url` (the Streamable HTTP endpoint).
2. `mcp_server_name` must match the declared server: `"linear"`.
3. The allowlist pattern is right, but MCP `configs` entries have no `type`. They take only `name` (the bare name the server reports), `enabled` and `permission_policy`, and not the web settings of `web_search` or `web_fetch`.
4. `web_search` is a built-in agent tool's name, which returns a 400, as do the prefixes `mcp__` and `ant__`. Use `get_weather`. An agent that already stores an `ant__` tool accepts only updates that send `tools` without it, and a new session that would run with it is refused (400).
5. `permission_policy` belongs beside `input_schema`, at the same level as `type`, `name` and `description`.

**Follow-up.** Can one existing session get different tools or servers without editing its agent? Yes. While the session is `idle`, `sessions.update()` replaces `agent.tools` and `agent.mcp_servers` for that session only, leaving the agent object unchanged. It cannot alter `vault_ids`, the attached credential vaults, which are set only at session creation.